**Q: I came across a page on claude.com called "Powered by Claude." What is it for, and how is it organized?**

Powered by Claude, at claude.com/partners/powered-by-claude, is a directory of companies whose products use Claude. It describes itself as "A curated list of businesses that use Claude to build better, faster, and safer." Each entry gives a short description of the business or product, followed by one or more category tags. The tags include Coding tools, Creative content, Cybersecurity, Business intelligence, Data and analytics, and Communications. A single listing can carry several tags: Elastic appears under both Cybersecurity and Data and analytics, while Cursor is tagged only as Coding tools.